Anthropic's ongoing commitments to lawyers who use Claude come in three parts. It will keep publishing how its systems work. It will keep its commercial terms aligned with what professional responsibility guidance requires. It will also keep engaging in the public conversation as the law develops. Anthropic stated these intentions in guidance reflecting publicly available legal authorities as of June 2026, where it also noted that this area of law is moving quickly.